**Haiku or Sonnet? I've got a busy tagging endpoint and a general writing helper.**

*The tagger fires constantly and has to respond quickly. The helper just needs to feel sharp.*

Split them. The tagging endpoint matches Claude Haiku 5.5 (`claude-haiku-5-5`), the fastest Claude model, intended for high-volume, latency-sensitive tasks. Its pricing starts from $0.10 per million input tokens and from $0.50 per million output tokens; keep the word "from" in your estimate, since those are starting prices.

The writing helper is an everyday task, which is where Claude Sonnet 5.6 (`claude-sonnet-5-6`) fits. It gives the best combination of speed and intelligence, at $2 per million input tokens and $10 per million output tokens.